**Q: I'm the Owner and I'm tired of being the bottleneck for Claude Ship changes. Can I hand this to a platform engineer without giving them control of our spending limits?**

On the Enterprise plan, you can. As an Owner, give the engineer the **Claude Ship Admin** permission. A Claude Ship admin can set up and manage all three GitHub pull request agents (Code Review, PR Steward, and Claude Approvals) for all repositories, and can view their analytics. The permission doesn't let them add usage credits or change organization spend limits. It does cover setting up agents whose token usage is billed through your organization's usage credits. PR Steward and Claude Approvals are in public beta, while Code Review is generally available.